**Can I register my event handlers after the user has joined the Zoom meeting? I figured they only matter once the call is live.**

That runs against the order given in the Meeting SDK Android preflight runbook of the partner-built Zoom plugin for Claude, in anthropics/knowledge-work-plugins. Handler registration belongs in the first step, together with initialization. The runbook's lifecycle has four steps:

1. Initialize the SDK and register event handlers.
2. Authenticate the SDK session or token.
3. Join or start the meeting or webinar with role-appropriate credentials.
4. Handle in-meeting events and network/media state updates.

Joining is the third step, so the handlers should already be in place and authentication already done before it happens.